**Q: Seven Premium seats on our Claude Team plan at $100 each means $700 of API credit a month, right?**

No, you'd get $500 USD. A Team plan adds up the credits for every seat ($20 per Standard seat, $100 per Premium seat) into a single monthly balance, and that balance is capped at $500.

Below the cap, the total is the plain sum. Three Standard seats and two Premium seats produce $260 a month. The seats that count are the ones on the plan at the start of that billing month, and this applies to the very first credit as well. If that five-seat team adds one more Premium seat, the following month's credit rises to $360.